Anthropic's guide "The AI investment firm" describes what sets apart the investment firms that are furthest along on the AI adoption curve. According to the guide, these firms have moved beyond piloting AI at the edges of their processes and on to rebuilding their operating model. It spells out the operating model in three parts: how the work is divided, who does it, and how it is controlled.